**Q: I just copied the external contributor review workflow from the Claude Code Action solutions guide. I assume Claude will now review every pull request that a first-timer sends from their fork?**

No. The guide, `docs/solutions.md` in `anthropics/claude-code-action`, puts a warning directly above that example: "As written, this doesn't run Claude on pull requests from forks, which is where first-time contributors' pull requests come from." So the people the workflow targets are the ones whose pull requests it skips until you change something. The same guide notes that the action skips fork pull requests unless `allow_fork_prs` is `true`. Its advice is to read the action's Security documentation before you allow them.